Priya runs a small web agency and hosts her clients' sites on Render's cloud. She already works in Claude most of the day and would like to handle hosting chores by typing plain requests there instead of switching tools.

The Render connector in the Claude marketplace covers this. It is Render's official MCP server, the piece that exposes Render's operations as tools for AI apps and agents. Through it, an AI app or agent can create, deploy and manage Render cloud infrastructure using natural language. To set it up, Priya opens the Render listing in the Claude marketplace and chooses "Add to Claude", which opens in a new tab. The listing's own summary reads: "Create, deploy, and manage your Render cloud infrastructure with natural language."